**Is there a way to hook Square up to Claude?**

Yes. Square appears as a plugin in the Claude marketplace, at claude.com/marketplace/plugins/square. A plugin here is an add-on that connects Claude to an outside service, and the Square page carries an "Add to Claude" link for that purpose. The listing's one-line summary says the Square plugin is for searching and managing three kinds of data: transaction data, merchant data, and payment data. Once Square is added, those are the records that the listing says a user can look up and work with from Claude.